"If it's AWS, use the long name" is the rule coded into a config loader for a veterinary clinic's appointment-reminder service. The rule was written for Amazon Bedrock, and now a teammate is adding Claude Platform on AWS as a second route to Claude Opus 4.6.

The loader has to key on the platform, not on the cloud vendor, because the two AWS routes name the model differently. Bedrock serves Claude Opus 4.6 on its `bedrock-runtime` endpoint, through the InvokeModel and Converse APIs, with a Bedrock-style ID. Claude Platform on AWS takes the short ID that the Claude API uses.

```text
Amazon Bedrock (bedrock-runtime)   global.anthropic.claude-opus-4-6-v1
Claude Platform on AWS             claude-opus-4-6
```

Microsoft Foundry and both versions of Claude Models on Google Cloud (Google managed and Anthropic managed) also take `claude-opus-4-6`. A simpler rule therefore works: default to the short ID and override it for Bedrock only.